**Why does Claude Desktop ignore `trustBootstrapDelivery` when our server returns it?**

*Added `trustBootstrapDelivery` and `bootstrapHeadersHelper` to the bootstrap JSON response. No effect. Bug?*

That is expected behavior. Both keys are labeled MDM only, which means Claude Desktop reads them from just two places: a device management (MDM) profile or the local configuration file. If either one appears in the response from your bootstrap server, the HTTPS endpoint that hands out per-user configuration, the app disregards it.

Move them to the profile or the local file. `bootstrapHeadersHelper` (since 1.32885.1) is the path to an executable that prints the headers for the bootstrap request, and `trustBootstrapDelivery` (since 1.26832.0) skips the consent prompt for the settings that the server delivers.